A contract review can go wrong by raising alarms over ordinary boilerplate, by saying nothing about clauses that are absent, by reading only part of a long PDF, or by treating the other party's template as if it were a negotiated draft. Each of these four mistakes gets a paired Bad example and Good example in the gotchas reference for the contract-review skill, part of Anthropic's Small Business plugin. That file is `small-business/skills/contract-review/reference/gotchas.md` in the GitHub repository anthropics/knowledge-work-plugins.